**PreCompact hook input in Claude Code**

A PreCompact hook runs before Claude Code compacts a conversation. Besides the common input fields, such as `session_id`, `transcript_path`, `cwd` and `hook_event_name`, it receives `trigger` and `custom_instructions`. When `trigger` is `manual`, `custom_instructions` carries whatever the user typed after `/compact`, or `null` if they typed nothing. When `trigger` is `auto`, `custom_instructions` is always `null`.

```json
{
  "session_id": "abc123",
  "transcript_path": "/Users/.../.claude/projects/.../00893aaf-19fa-41d2-8238-13269b9b3ca0.jsonl",
  "cwd": "/Users/...",
  "hook_event_name": "PreCompact",
  "trigger": "manual",
  "custom_instructions": null
}
```